`available_on_other_model` tokens are the more tightly limited kind of token in Resumable Messages, a Claude Platform beta feature for continuing stopped turns. A normal resumption token lasts 24 hours, whereas this kind expires after 5 minutes. Its scope is narrower as well. Like any resumption token it works only for the organization and workspace that received it, and in addition it is bound to the platform.